# How to check a customer quote before release in quote-build

The `quote-build` skill in Anthropic's Claude for Manufacturing plugin directs Claude to inspect the customer-facing quote before anything is sent.

1. **Confirm the packaging.** The quote uses the plant's template and sits between `=== CUSTOMER QUOTE — SENDABLE ===` and `=== END ===`. The cost basis has a separate block, from `=== INTERNAL COST SHEET — NOT FOR CUSTOMER ===` to `=== END ===`; undelimited cost prose is no substitute for it. Estimator notes belonging to neither document stay outside both.

2. **Confirm the assumptions describe scope.** They state what was quoted and omit the estimating method. They give the drawing revision priced to and the tolerances as read, as in the skill's example: *"priced to PN-4471-B Rev 2; unspecified tolerances ±0.005 in per the drawing's general note"*. A capability flag is worded as a statement of scope.

3. **Read the customer block alone and reject it if it holds any of these:**
   - an hours figure for setup, run, cycle or machine time, per piece or per job;
   - a low, expected or high range;
   - a rung, path or source of an hour (routing, actuals, CAM, feature path, geometry estimate, first principles);
   - a cutting-data basis label: `plant_library`, `estimator_entered`, `fusion_default`, library defaults;
   - a variance, `probable_standard`, or anything from `cost_down_proposals`;
   - a rate value from an `MFG_*` variable or the plant profile, or a figure that is one times something;
   - the word "margin" in any form, including a percentage or a line item;
   - a description of which pricing rule was used;
   - any customer's name other than the addressee's.

4. **Rewrite a rejected block.** Adding an annotation is not a fix.

The complete list is in the plugin's `shared/secret-config.md`, under *The outbound document check*.